A bug in a workflow's code and a thread failure that the workflow allows to end the run look the same at the end of a dynamic workflow run in Claude Managed Agents (beta). So do a failed thread creation that ends the run and a violation of a workflow rule other than a limit. A client therefore can't conclude from the error type that the workflow's own code is to blame, since a failing dependency may lie behind it. All of these cases are reported on `workflow_run.status_ended` with `result.error.type` set to `program_error`.